**I'm new to this. How is a Small Business plugin skill supposed to search a Gmail label, and what if the label has a space in its name?**

Search by the label's display name, the name a person sees, and not by its ID. The Gmail inbox traps guide in Anthropic's Small Business plugin gives two steps. First call the Gmail connector's `list_labels` to confirm that the label exists and see how many messages it holds. Then run the search using the name:

```
label:Leads
label:AP
label:Support
```

A name made of several words goes in quotes:

```
label:"Client work"
```

The guide sets this rule because, in its comparison, the ID form of a label query returned nothing for a label that held messages.